Lena's company hosts its inference gateway on the internal network, under `example.corp`. Conversations work, but in Code sessions Claude can't fetch public web pages, even though her PAC (proxy auto-configuration) script names a proxy for outside hosts.

The script returns `DIRECT` for the inference endpoint. In Claude Desktop on 3P, the agent (the Claude Code engine that runs sessions) then gets no proxy at all, even for hosts the script would proxy.

If the agent's other traffic must use a proxy, Lena sets `HTTPS_PROXY` and a `NO_PROXY` entry for the gateway's domain in Claude Code managed settings, which take precedence in Claude Desktop 1.44121.1 or later:

```json
{
  "env": {
    "HTTPS_PROXY": "http://proxy.example.com:8080",
    "NO_PROXY": "localhost,127.0.0.1,::1,.example.corp"
  },
  "parentSettingsBehavior": "merge"
}
```

She includes `parentSettingsBehavior` in a device's first managed settings, which could otherwise replace Claude Desktop's policy, including the sandbox. In existing settings, she leaves that key alone.